**Conceptually, how many places can a request break as it travels through an MCP tunnel on Claude Platform? I like having a mental model before I read logs.**

Three, and they're best checked in this sequence:

1. The outbound connection to the tunnel edge. cloudflared's logs are the first place to look here.
2. The inner TLS, which runs from Anthropic to your proxy. A rejected certificate shows up in the proxy's logs as `tls handshake failed`.
3. Routing and IP validation toward the upstream MCP server, the server that the proxy forwards to. Typical proxy messages are `no route for host` and `IP validation failed: <ip> is not a private address`.

Move to the next layer once you've ruled out the one before it. MCP tunnels on Claude Platform are a research preview feature.